Rosalind teaches a high school civics class, and her students had started asking what happens when a government agency wants an AI company to hand over information about the people who use it. She wanted a real example to put on the board.

Anthropic, the company behind Claude, publishes a policy for handling governmental requests for user information, and it names the values underneath it directly: trust and transparency, which Anthropic calls paramount. The concrete rules follow from those values. Anthropic discloses customer or end-user information only under valid legal process, apart from an emergency that may result in imminent physical harm or death where prompt disclosure may avert it. It checks each request for legal validity, and it notifies users unless legally prohibited or a rare exception applies. Rosalind wrote the two values at the top and listed the rules beneath them.